**How can I tell "this call could never get Priority Tier" apart from "it qualified, but we were out of capacity"?**

Look for the `anthropic-priority-*` headers on the Claude API response, such as `anthropic-priority-input-tokens-remaining`. Their presence shows that the request was eligible for Priority Tier, and that holds even when the request was over the limit. They are returned for `service_tier="auto"` requests on a model with a Priority Tier commitment. Pair them with `service_tier` in the response's `usage` object, which gives the tier actually assigned: headers present but a tier other than `"priority"` means eligible yet not served on Priority Tier. Service tiers are legacy, and Priority Tier is limited to existing commitments.